**We store Claude Fable 5.2 transcripts and replay them from a second, unrelated account for regression tests. Does the earlier reasoning come along?**

It doesn't. The earlier reasoning lives in the `thinking` blocks of the stored conversation, and the API drops Claude Fable 5.2 thinking blocks that another account produced. A replay from the unrelated account runs without them, so it doesn't reproduce the context of the original run. To keep the reasoning, replay each stored conversation through the account that produced it, or through an account linked to that one. If your archive mixes conversations from several accounts, track which account generated each one so you can route it correctly.